**Which tools come with the connector?**

An IT administrator is writing an internal note on the add-ons his company's service team uses with Claude. For the one that reads service tickets and manuals, he wants an exact list of the tools it gives Claude.

That add-on is the Motherboard connector, which links Claude to Motherboard, a service knowledge platform for field service teams. A tool is a named function that Claude can call through the connector. The Motherboard connector exposes twelve:

```
count_linked
describe
get_motherboard_guide
get_object
list_objects
query_ontology
read_cited_page
read_sop
read_source_page
search_objects
search_service_knowledge
traverse_link
```

The administrator can add to his note that the connector is strictly read-only, so it cannot create, change or delete anything, and that every request runs under the user's own Motherboard account and role.